**Q: Claude Code slash command: how do I grab everything typed after the name?**

Use `$ARGUMENTS`. Inside a command file, that placeholder captures all of the arguments as one string. The command-development skill in Anthropic's plugin-dev plugin illustrates it with a command that fixes an issue by number:

```markdown
---
description: Fix issue by number
argument-hint: [issue-number]
---

Fix issue #$ARGUMENTS following our coding standards and best practices.
```

Running `/fix-issue 123` expands the prompt to "Fix issue #123 following our coding standards...", and `/fix-issue 456` produces the same prompt with 456 in place of 123.